Two places show the identifier that goes into the organization tag on an Azure Key Vault key for Claude's customer-managed encryption keys (CMEK). In claude.ai, look at the **Organization and access** page under **Organization settings**. In the Claude Console, open the Organization page at platform.claude.com/settings/organization. Use the UUID without its `org_` prefix, put it in lowercase for the tag, and give it to whoever creates the key. That UUID is the Anthropic organization ID.